# Connecting to a server with the Python MCP SDK

A Python program that uses the Model Context Protocol (MCP) reaches a server through one object, the SDK's `Client`. Asking which tools the server offers is a method on `Client`, and so is calling one of those tools. The chatbot from the "Build an MCP client" tutorial (docs version 2026-07-28, Python MCP SDK 2.4.0 or higher) opens its connection in a method of its `MCPClient` class:

```python
async def connect_to_server(self, server_command: list[str]):
    server_params = StdioServerParameters(command=server_command[0], args=server_command[1:])

    self.client = await self.exit_stack.enter_async_context(
        Client(
            server_params,
            mode="auto",
            client_info=Implementation(name="mcp-client-python", version="1.0.0"),
        )
    )

    response = await self.client.list_tools()
    self.tools = [
        {"name": tool.name, "description": tool.description, "input_schema": tool.input_schema}
        for tool in response.tools
    ]
```

The argument `server_command` is the command that starts the server, followed by its arguments. Its first element becomes `command` and the remaining elements become `args`. Once `Client` receives these `StdioServerParameters`, it launches the command itself. The client is entered through `self.exit_stack`, an `AsyncExitStack`, and it identifies itself with an `Implementation` named `mcp-client-python` at version `1.0.0`.

The setting `mode="auto"` is written out here even though it is already the SDK's default. In this mode the client first probes `server/discover`, and it falls back to the 2025-11-25 handshake.

After connecting, the method awaits `list_tools()` and turns every entry of `response.tools` into a dictionary with three keys: `name`, `description`, and `input_schema`. That listing happens a single time, during the connection. If the server changes its tools afterwards, this client does not follow the change, and `self.tools` keeps what it received at the start.